# How to cache the fixed half of a custom system prompt in the TypeScript Agent SDK

Many agents built with the Claude Agent SDK use a custom system prompt with two kinds of text: instructions that never vary, and context that differs per request, such as the customer or ticket being handled. Passed as a single string, any change in the context alters the whole system prompt, and the fixed instructions miss the prompt cache too. The TypeScript SDK solves this with an array form of `systemPrompt`. The Python SDK has no array form.

**1. Import the marker.** `SYSTEM_PROMPT_DYNAMIC_BOUNDARY` comes from `@anthropic-ai/claude-agent-sdk`.

**2. Give it its own array element,** after the static text and before the per-request text:

```typescript
import { readFile } from "node:fs/promises";
import { query, SYSTEM_PROMPT_DYNAMIC_BOUNDARY } from "@anthropic-ai/claude-agent-sdk";

const instructions = await readFile("triage-instructions.md", "utf8");
const ticketContext = "Customer plan: Enterprise. Other open tickets from this customer: 3.";

for await (const message of query({
  prompt: "Triage ticket 4821",
  options: {
    systemPrompt: [instructions, SYSTEM_PROMPT_DYNAMIC_BOUNDARY, ticketContext]
  }
})) {
  // ...
}
```

The SDK sends what precedes the marker as one text block and what follows it as a second, and each block has its own cache breakpoint.

**3. Check your version.** Outside the Claude API and Claude Platform on AWS, for example on Amazon Bedrock or through an LLM gateway, the split needs Claude Code v2.1.334 or later. The same minimum applies when pre-release capabilities are off, such as after setting `CLAUDE_CODE_DISABLE_EXPERIMENTAL_BETAS=1`. The TypeScript Agent SDK bundles v2.1.334 or later from v0.3.334.

**4. Track the cache.** Each result message carries `cache_creation_input_tokens` and `cache_read_input_tokens`, the fields for following prompt cache tokens.